`google-github-actions/auth@v2` handles authentication in the Claude Code Action example workflow for GCP Vertex AI with OIDC (OpenID Connect). The step passes `workload_identity_provider` from the secret `GCP_WORKLOAD_IDENTITY_PROVIDER` and `service_account` from the secret `GCP_SERVICE_ACCOUNT`. Later in the same workflow, `anthropics/claude-code-action@v1` runs with `use_vertex: "true"`.

```yaml
- name: Authenticate to Google Cloud
  uses: google-github-actions/auth@v2
  with:
    workload_identity_provider: ${{ secrets.GCP_WORKLOAD_IDENTITY_PROVIDER }}
    service_account: ${{ secrets.GCP_SERVICE_ACCOUNT }}
```